**monday.com on infrastructure for agents**

monday.com's team learned in its agent-first rebuild that capability needs infrastructure to match. The team says agents perform at a different level when they are grounded in live project data, team history, and structured workflows. It adds a condition for large deployments: at enterprise scale, the backend has to hold. The lesson appeared in Anthropic's article of August 20, 2026.